# Timing reference: when a Claude for Government Config change reaches members

After a tenant administrator or organization owner saves a change on the Config page, the delay depends on what the setting governs. Settings for the admin portal apply at once. Settings for the Claude applications are delivered when each member's application next refreshes its configuration, and the administrator pushes nothing.

| Change | When it takes effect |
|---|---|
| Admin portal setting | Immediately |
| Most application settings | When the member restarts the application |
| A few Claude Desktop settings, such as **Claude Desktop banner** | In the running application without a restart, on Claude Desktop 2.2553.0 and later |
| Claude Code command-line tool settings | At startup and on an hourly poll |
| Shorter **Session idle timeout** | New sign-ins immediately; signed-in members within the timeout period their session already had |
| **Maximum session length** raised or removed | New sign-ins only |
| **Maximum session length** lowered or set for the first time | Also reaches signed-in members, within up to one idle timeout period |

Claude Desktop handles restarts in two stages. It first prompts the member to restart, and it makes the restart mandatory once the **Restart deadline for configuration changes** has passed.

The two rows for **Maximum session length** are asymmetric. A member who is already signed in gains nothing from a longer or removed maximum until a new sign-in, but a stricter or newly added maximum does reach that member's existing session.